"File's updated, what else is there?" writes a contractor who looks after a boat charter company's booking tools. He has put a new credential on the host after a leak and is ready to close the ticket.

Two steps remain on a Docker Compose install of a Claude Enterprise MCP tunnel once the new connect token is stored in `data/connect-token`. From the deployment directory, recreate the tunnel client and then read its log:

```bash
docker compose up -d --force-recreate --no-deps tunnel-client
docker compose logs tunnel-client
```

The log has to pass two checks: it shows `relay authenticated`, and it contains no `at capacity` line. If the first message is missing or the second one appears, he looks up the cause among the tunnel client errors. If the tunnel's certificate authority was also revoked, replacing it follows these steps.